Audit and governance teams at Enterprise organizations can treat transcript access for Cowork and Claude Code sessions as a stable part of their process. That is the reason Anthropic gave in its claude.com changelog when it moved Compliance API session transcripts out of beta. The interface concerned is the set of Compliance API session endpoints, which reached general availability for those two kinds of session. Anthropic filed the announcement under the Security and Legal departments, with Enterprise as the account type.